**I tested Auto mode through our LLM gateway, exported the Claude Desktop diagnostic report, and there's no `cli_api_auto_mode_server_check` entry from after my start time. What now?**

An absent line means that the session recorded nothing about the model provider's review of its actions. Begin by confirming that the session really ran with its permission mode set to **Auto**. Then update Claude Desktop. The same escalation route covers two other situations: a `cli_api_auto_mode_server_check` line whose state or reason isn't one of the documented ones, and recommended steps that you followed without fixing the problem. In either case, share the diagnostic report with your Anthropic representative.